**Base path for WIF issuer and rule management?**

*I assumed Workload Identity Federation was Console-only until someone mentioned endpoints. Where are they?*

They are part of the Claude Admin API and sit under the same `/v1/organizations` prefix as its other endpoints. Three kinds of Workload Identity Federation (WIF) resource can be created and managed there: service accounts, federation issuers and federation rules.

That lets you store the configuration as infrastructure as code, have a CI job provision it, or apply an identical setup to several organizations without repeating the clicks in the Claude Console. Requests need an OAuth bearer token with the `org:admin` scope. One piece stays manual: the rule that grants `org:admin` to an automated workload has to be made in the Console.